Risk-level categories replace a single yes/no verdict in a Claude content moderation system with several grades, each standing for a different level of risk. Their benefit is control over how aggressively the application moderates. As an example policy, user queries deemed high risk can be blocked automatically, while a user who has sent many medium-risk queries can be flagged for review by a human.